**After I tweaked `output_config` on a single turn, the Messages API answered `thread_fingerprint_mismatch`. What else triggers that?**

This 400 means a request in a message thread (beta) changed a fixed field, one that must hold the same value throughout the thread. The error names the fields that differ, so read it first. The fixed fields are:

- `model`
- `tool_choice`
- `thinking`
- `mcp_servers`, except each server's authorization token
- `context_management`
- `output_config`
- the `skills` in `container`
- top-level `cache_control`
- the set of `anthropic-beta` values

Either restore the original `output_config`, or start a new thread by sending the full conversation in a create request with the new value. The SDK thread helper lets this error through to your code by default.